Client-side refusal retry, in which your code resends a request that returned `stop_reason: "refusal"` to a different Claude model, has stable status on each of these platforms:

- Claude API
- Amazon Bedrock
- Amazon Bedrock (bedrock-runtime)
- Claude Platform on AWS
- Claude Models on Google Cloud (Anthropic managed)
- Claude Models on Google Cloud (Google managed)
- Microsoft Foundry

All seven entries are marked stable, with none in beta.